A purchasing manager hears that a cracked casting has turned up again and that the vendor may be at fault. He opens the quality dashboard expecting the full picture on that vendor.

The Quality Register in the Claude for Manufacturing plugin gives him two markers. A recurrence whose previous fix did not hold is flagged on its own row, so the repeat defect is visible among the NCRs (nonconformance reports). A supplier-caused case is marked as well, but the supplier-caused flag shows in the register as a flag only. The plugin's rules keep the supplier signal on its own Supply Chain page, as laid down in the shared file `command-center.md`. The manager can use the register to see which rows are repeats and which are supplier-caused, and he turns to the Supply Chain page for the supplier signal.